A developer building a spreadsheet-cleanup agent wants old tool output removed from long runs. While writing the design notes for the change, he needs an accurate line on how the data is handled and when the removal happens.

The feature is context editing, which selectively clears content from the conversation history on `/v1/messages` with `context_management`. It is in beta and uses the header `context-management-2025-06-27`. Context editing is eligible for zero data retention, with the condition that restrictions apply to Covered Models. His notes should include that condition and not describe eligibility as unconditional.

On timing, both kinds of context edit, tool use clearing and thinking clearing, are applied in real time. They run server-side, before the prompt reaches Claude. The strategies are named `clear_tool_uses_20250919` and `clear_thinking_20251015`, and the first one covers his old tool output.